**root-cause-capa, Step 3: candidate causal chains**

Step 3 of root-cause-capa, a skill in Anthropic's Claude for Manufacturing plugin, states each candidate cause as a chain rather than a label. Its illustration is: material lot variation → hardness above nominal → tool wear accelerated → dimension drift. Every link carries two lines of its own, For and Against, each citing the source record; a single For and Against pair covering the whole candidate is not accepted. A link that has nothing under For is named as the weak point of that chain, in those words.